Before any part of a meeting prep document goes to a client, the advisor should be advised to put those excerpts through `/compliance`, another skill in the same plugin. The recommendation is conditional: it applies when the document or an excerpt will be shared with the client. It goes along with a duty to flag content that is compliance-sensitive, and both are instructions to Claude in the `/pre-meeting` skill of Anthropic's Claude for Financial Advisors plugin.